`list` followed by `download` is the Files API sequence for gathering the deliverables of a Claude Managed Agents session. The `list` call takes a `scope_id` that identifies the session, along with the beta flag `managed-agents-2026-04-01`, and returns the files that this session wrote to `/mnt/session/outputs/`. The `download` call then fetches one of those files by its ID and is repeated for each file. In the TypeScript SDK:

```ts
const files = await client.beta.files.list({
  scope_id,
  betas: ["managed-agents-2026-04-01"],
});

// once per file ID
const response = await client.beta.files.download(id);
```